Oluwaseun, a data engineer, lets Claude Code run in auto mode while it cleans up pipeline scripts. He wants to read the rules behind that mode and adjust one, and he has been looking for a place inside the session to do it.

That place is the `/permissions` command. Claude Code 2.1.246 (August 25, 2026) added an Auto mode tab there for viewing and editing the auto mode classifier rules. Oluwaseun types the command in his session:

```
/permissions
```

He then opens the Auto mode tab, where he can both read the classifier rules and change them. If the tab is missing, he can run `claude --version` to check the installed version, since the tab first appeared in 2.1.246.